**Worked example: four agents on a private equity due diligence**

Model Context Protocol (MCP) is an open framework, developed by Anthropic, that lets financial agents connect and interact with external tools, applications and data sources. Anthropic's financial services guide to building autonomous AI agents argues that MCP's "true power emerges when orchestrating multiple specialized agents into collaborative intelligence networks." On this view, a financial institution can assemble a team of agents in which every member contributes its own expertise.

The guide illustrates the idea with an example private equity due diligence workflow, which divides the work among four agents.

1. **Market context.** The Market Analysis Agent connects to a FactSet MCP server. From it, the agent gathers sector trends and comparable transactions.
2. **Valuation.** The Financial Modeling Agent reaches internal data warehouses through enterprise MCP servers and builds valuation models.
3. **Potential issues.** The Risk Assessment Agent queries compliance databases and regulatory feeds to identify potential issues.
4. **Final materials.** The Synthesis Agent aggregates the insights of all the specialists and generates investment committee materials.

Three of the four agents are specialists, each paired with its own kind of data, and the fourth works from their results. The example also shows MCP servers used for two kinds of source, since one agent uses a server for FactSet while another uses enterprise servers for internal data warehouses.